A budget officer in a program office has a set amount of funding for the year. She is wary of an AI service whose bill rises with use and has no ceiling.

Claude for Government billing, as Anthropic described it on July 7, 2026, lets program offices tie AI spend to appropriated funds. Her office has two ways to set up seats. It can use standard seats, or it can define its own seat tiers, each with spend limits and model limits. Usage itself is purchased in fixed increments with a hard not-to-exceed cap. So she decides how much usage to buy, in those fixed increments, and the cap sets the most that can be spent. If some staff need more than others, tiers that her office defines can carry different limits. The product was in beta at that announcement.